`git.max_session_transfer_bytes` limits the Git traffic, in bytes, that one self-hosted Claude Managed Agents server carries for one session, counting uploads and downloads together. The default is `8589934592` (8 GiB). A value of `0` means no limit, and any other value must be at least `1048576`. The count restarts at zero each time a sandbox picks up the session. At the limit, the server refuses the session's next Git requests with a `403`.